An office manager's inbox assistant must comb through years of messages to find a few lines about a vendor. The developer maintaining it worries that the irrelevant threads will slow the search and crowd out what matters.

Subagents address both concerns, and the Claude Agent SDK supports them by default. Anthropic's September 29, 2025 article gives two main reasons they are useful. The first is parallelization: multiple subagents can work on different tasks simultaneously. The second is context management: each subagent uses its own isolated context window and sends only relevant information back to the orchestrator rather than its full context. Anthropic calls them ideal for sifting through large amounts of information where most of it won't be useful. Its example email agent could spin off several search subagents in parallel, each running different queries and returning relevant excerpts instead of full threads.